**Checklist for MCP servers behind a tunnel?**

A Claude Enterprise MCP tunnel sets three conditions, and each of your MCP servers has to meet all of them:

- It uses the Streamable HTTP transport.
- It requires OAuth.
- It fits within the limits for MCP servers.

OAuth must be required by the server itself. The tunnel stack's proxy doesn't authenticate its caller, so any process that can reach the proxy can reach your MCP servers. When you later define routes in `values.yaml`, route only to MCP servers that require OAuth and, if sign-in needs it, to their authorization server. Fix a server that uses another transport or accepts unauthenticated calls before you put it behind the tunnel.